The effort setting doubles as a lever for tool usage on Claude Opus 4.8. This model leans toward reasoning rather than tool calls, a tendency that gives better results in most cases. Increasing effort, the parameter that trades token spend for intelligence, raises the level of tool use, especially in knowledge work. In agentic search and coding, `high` or `xhigh` shows substantially more tool usage.